**Would `Wiki_Prod: https://wiki-mcp.example.corp/api` be a valid route on a Claude Enterprise MCP tunnel?**

No. It breaks three rules. A route maps a name to an internal server, and the name may contain only lowercase letters, digits, and hyphens, which rules out the capitals and the underscore. The internal URL must have the form `scheme://host:port` with no path, so it needs a port and must lose `/api`. A valid shape looks like this:

```yaml
wiki-prod: https://wiki-mcp.example.corp:8443
```

Because the scheme is `https://`, the proxy settings also need either `include_system_cas` or a mounted `ca_file`. Keep in mind too that the tunnel stack needs at least one route to a server.